SEP-2468 is a Model Context Protocol (MCP) proposal, created 2026-03-25, that serves as a mitigation against OAuth mix-up attacks. In a mix-up attack, an attacker causes a client to associate an authorization response with the wrong authorization server, which can lead to token leakage or privilege escalation. The proposal counters this with the `iss` (issuer) parameter, and it points to RFC 9207 Section 4 for the security considerations of that mechanism.